An e-learning company's screening server writes "clean, no restricted tags" to its log whenever an uploaded exam key matches nothing on the block list. A developer reviewing the logs sees one entry where the list of tags came back empty.

The log wording claims too much. In Inference hooks, the Claude Enterprise feature whose beta file checks send each covered upload's file frame to an organization's AI security server, a `sensitivity_labels.type` of `found` comes with `labels`, the Microsoft Purview labels Anthropic found. That list can be empty or incomplete, so a missing match doesn't show that the file carries none of the company's labels. When `labels` is empty, the server should apply whatever policy the company has for unlabeled files. When it has entries but none match, the file shouldn't be allowed only because no blocked label turned up.